**What do a role's name and description actually look like?**

*Before I build a report on top of the Claude Compliance API, I'd love a feel for the values. Are they cryptic codes, or text a person could read?*

The example values are readable text. The sample 200 response for List Compliance Roles (`GET /v1/compliance/organizations/{org_uuid}/roles`) includes one role whose `name` is "Organization Admin" and whose `description` is "Full administrative access to organization settings and members":

```json
{
  "id": "rbac_role_01SGBg3kEnZrdsVR2QmyJbvD",
  "created_at": "2025-03-12T18:22:41.123456Z",
  "description": "Full administrative access to organization settings and members",
  "name": "Organization Admin",
  "updated_at": "2025-03-14T09:05:17.456789Z"
}
```

This record is only a sample. Call the endpoint with your own `org_uuid` to see the roles your organization has.